**Trusting Keycloak or Dex behind corporate PKI**

A Claude apps gateway whose identity provider is Keycloak or Dex behind corporate PKI can be given the corporate CA certificate to trust. Doing so replaces every other trusted CA, though solely for the gateway's identity provider requests. The value must be the PEM text of the certificate; a bare filename will not do. For a certificate mounted on disk, write `${file:/etc/gateway/idp-ca.pem}` so that the contents are read in. The optional field that takes it is `oidc.ca_cert_pem` in `gateway.yaml`.